**There's a line in my Outlook Instructions field wrapped in two odd marker lines. Can I tidy those up?**

Be careful, because the markers may be doing a job. Claude for Outlook places its draft preferences summary, built from your edits to drafts, on one line between two marker lines. While learning draft preferences is off, chat requests leave out a summary that is still in that form. If you edit those lines, the add-in may not recognize the summary, and it then sends it along with the rest of the Instructions field. If you don't want the summary, delete it in Settings rather than reformatting it. Add-in versions from April 13 to 17, 2026 also wrote a writing-style note between marker lines.